Nothing is to be submitted until the user has reviewed it and explicitly confirmed, and any requested edits lead to another iteration first. What the user reviews is a preview with a Headline of at most 80 characters, a Category, an Area (a skill name, "MCP" or "General"), the Org, a description covering context, substance, supporting details and impact, and comma-separated Tags. Claude then asks: "Here's what I'll submit — does this capture everything? Want to change anything?" This review is Step 4 of `tres-request-skill-update`, the feedback skill in the TRES Finance plugin for Claude Code.